**Q: I've finished wiring Okta to the Claude API, I think. How can I tell the token swap really worked?**

Look at what the exchange returns. In Workload Identity Federation, your workload presents the JWT it got from Okta and Anthropic responds with a short-lived token of its own. A successful response contains an `access_token` whose value begins with `sk-ant-oat01-`, along with `expires_in`, a value measured in seconds. Be careful not to confuse the two tokens: Okta's token endpoint also returns a field called `access_token`, but that one holds the Okta JWT that goes into the exchange. The `sk-ant-oat01-` prefix is what you check on the Anthropic token that comes out.